The `quote-build` skill in Claude for Manufacturing, a plugin from Anthropic, describes what goes wrong when a customer's counter to a quote is handled as a fresh quote. A plant ends up with four versions in circulation and no record of what was conceded, and two people quote the same job to the same customer at different prices. The skill says this "happens constantly" and calls it "entirely a bookkeeping failure."